**After I update an environment with the Claude API, what comes back? And should I parse it differently for self-hosted versus cloud?**

The beta Update Environment method (`POST /v1/environments/{environment_id}`) returns a `BetaEnvironment` object, a unified resource used for both cloud and self-hosted environments, so the returned object type is the same in both cases. A successful 200 response includes `id` (for example `env_011CZkZ9X2dpNyB7HsEFoRfW`), `type` with the value `"environment"`, `name`, `description`, `metadata`, `config`, `scope`, and the fields `archived_at`, `created_at` and `updated_at`. In an example response for a cloud environment, `config` has `"type": "cloud"`, `archived_at` is null, and `created_at` holds a timestamp such as `"2026-03-15T10:00:00Z"`.